Hoping to have Claude request several of her inventory functions at once, Fatima searches for a special switch to turn on in her Python app on Amazon Bedrock. She already has a few working tools and expects this change to need different machinery.

What she needs is a batch tool, a tool that invokes multiple other tools, and it is implemented just like the tools she already has. It takes two pieces. The first is a tool specification, here named `batch_tool`, whose input is an `invocations` array where each item has a `name` and an `arguments` JSON string. The second is a function that handles the call when Claude uses the tool:

```python
def run_batch(tool_input):
    batch_output = []
    for invocation in tool_input["invocations"]:
        tool_name = invocation["name"]
        args = json.loads(invocation["arguments"])

        tool_output = run_tool(tool_name, args)
        batch_output.append({"tool_name": tool_name, "output": tool_output})

    return batch_output
```

`run_tool` is her existing function that runs a tool by name. It also needs a case that sends `batch_tool` calls to `run_batch`.